Waybill.ge, a Claude marketplace plugin for companies in Georgia, includes support for petroleum special invoices. Through it, users can view these invoices in a plain-language conversation with Claude. For the petroleum special invoices that a user receives, the plugin goes further than viewing: the user can confirm them or reject them.